The Claude Code topic area at Code with Claude Tokyo, which Anthropic scheduled for 10 June 2026, covers how teams run Claude Code at scale. The event page names four subjects within it: long-horizon tasks, multi-repo work, parallel agents, and the infrastructure around them. Research and Claude Platform are the other two listed areas.